Without any cases set aside for testing, a tuned Claude-powered app has only one before-and-after figure available: the change in score across the full eval set. Eval hill-climbing reports that whole-set delta with the label **directional**. A run that reserved a slice of cases until the very end closes differently, by scoring that slice on the baseline and on the winner and on no other variant. This second arrangement is the optional three-way split.